The **Web search** row among a user's built-in tools in Claude Desktop on third-party (3P) controls the search that the inference provider or gateway runs. It appears where one of them runs Web Search and `disabledBuiltinTools` doesn't list the tool. If the administrator configures the built-in web search, which lets the organization choose the search backend, that server gets a separate row. Users find it under **Plugins > Your plugins > Show all** and under **Plugins** in the **+** menu, and they control search from it.